# Questions and Answers: Filling a Content Calendar With the social-content-engine Skill

The social-content-engine skill belongs to Anthropic's Small Business plugin. These answers reflect the guidance it gives Claude for planning an owner's posts.

**I run the business alone. How much should I publish?**
The skill's workable starting cadence for a solo owner with no marketing help is 2 posts a week and 1 email a month.

**What if I have help?**
An owner with an office manager starts at 3–4 posts a week and 1 email every two weeks. A business that has someone on marketing starts at 5 posts a week with a weekly email.

**Why is only a fifth of the calendar selling something?**
The skill's position is that an all-promotion calendar stops working. Offers, meaning the actual ask, get roughly 20%. About 40% goes to useful posts that teach something, 30% to proof showing real work and real customers, and 10% to people posts about who the owner is. For an HVAC business, a useful post might be "What that rattling noise usually means" and an offer might be "Tune-up slots for July are open."

**Why does Claude ask for job photos?**
They supply proof posts, such as a finished install shown before and after. The skill says these are the rows owners underuse and also the ones that perform.

**Does every placement need its own new design?**
No. One approved design feeds several placements. Claude is told to resize the approved asset rather than generate another, because that costs a fraction of the quota and keeps the look of the campaign consistent.